**Reading the Evaluation Report from the Claude Cookbook "Tool evaluation" notebook**

The Claude Cookbook notebook "Tool evaluation", published September 10, 2025, uses the Anthropic Python SDK to give an agent a set of tools, run it on tasks loaded from an XML file, and print a Markdown Evaluation Report. The notebook sets `model = "claude-sonnet-4-6"`.

A Summary block comes first, and it carries four metrics: Accuracy, Average Task Duration, Average Tool Calls per Task, and Total Tool Calls. For the sample run, which tested a calculator tool whose description strings were left empty, the block read:

```
- **Accuracy**: 7/8 (87.5%)
- **Average Task Duration**: 22.73s
- **Average Tool Calls per Task**: 7.75
- **Total Tool Calls**: 62
```

One entry per task follows. An entry lists the Prompt, the Ground Truth Response (the expected answer from the evaluation file), the Actual Response, a Correct mark of ✅ or ❌, and the Duration of the task. Tool Calls is a JSON object keyed by tool name, holding a `count` and a `durations` list with one timing per call. The entry ends with two passages that the agent wrote itself: a Summary of the steps it took and Feedback on the tools.

Duration and `durations` measure different things. In the sample run each calculator call finished in about 0.0001 seconds, yet the compound interest task lasted 18.64s across 6 calls and the projectile task lasted 31.06s across 12 calls. The calculator's own execution was therefore a tiny part of each task's time.